**Q: Can someone show me a real success result from removing a marketplace with JSON output? I want to write a test fixture.**

Here is the Claude Code command:

```bash
claude plugin marketplace remove your-marketplace --json
```

And here is the object it prints on the last line of stdout:

```json
{"command":"marketplace-remove","outcome":"ok","marketplace":"your-marketplace","message":"Successfully removed marketplace: your-marketplace"}
```

Note that `command` holds the hyphenated value `marketplace-remove`, not just `remove`. The `outcome` is `ok`, `marketplace` gives the name of the marketplace that was removed, and `message` is the human-readable description. The `marketplace` field is one that appears only when it applies, while `command`, `outcome` and `message` are the standard fields.